**Q: I inherited a quiz script that sets `max_tokens=1`, and every response has `stop_reason` `max_tokens`. Is it broken?**

```python
message = anthropic.Anthropic().messages.create(
    model="claude-opus-4-5-20251101",
    max_tokens=1,
    messages=[
        {"role": "user", "content": "What is Latin for ant? (A) Apoidea, (B) Rhopalocera, (C) Formicidae"},
        {"role": "assistant", "content": "The answer is ("},
    ],
)
```

A: That Python code works as designed. The final `assistant` message is a prefill, text that the model continues. It stops right before the answer's letter, so Claude Opus 4.5 writes the letter first. The one-token limit then ends the response, which leaves `text` as just `C` and `stop_reason` as `max_tokens`. Raise `max_tokens` if you want a longer answer. Mind the model's status: Claude Opus 4.5 is deprecated on Anthropic-operated platforms, and its recommended replacement doesn't accept a prefill, so the pattern won't survive the migration.